**Warm and cold runs in the same results table**

A developer evaluates two configurations of a Claude application one after the other and sees a gap in both spend and speed. Before crediting the gap to the configurations, the developer should ask what state the prompt cache was in. A variant running warm, with cached content to read, and a variant running cold are not measured under equal conditions, so run order explains some of the gap. The requirement is a cache hit rate comparable across variants, and a material mismatch is reason to flag the result.